`subject_prefix` lets an Anthropic federation rule match a token's subject (`sub`) during Workload Identity Federation for the Claude API. It can be used alongside the `claims` map or in place of it. With Microsoft Entra managed identities, a `subject_prefix` holding the complete 36-character object ID matches only that subject, because these `sub` values are fixed-length canonical GUIDs. That exactness comes from Entra's subject format and is not a general property of `subject_prefix`.

```json
"match": {
  "subject_prefix": "<FULL_36_CHARACTER_OBJECT_ID>"
}
```